**Claude is off in one of our channels and has to stay that way. How can I tell ahead of time whether removing it from Claude Tag would undo that?**

Look at what the channel would inherit, since a removed channel has no settings of its own. Call List Slack Workspaces in the Claude Tag API with `include_inherited` set to `true`. The parameter is `includeInherited` in Java and PHP, and `IncludeInherited` in C# and Go.

Find the channel's workspace in the result and read its `enabled` setting (`Enabled` in C# and Go). A value of `true` means removal would switch Claude back on, so keep the channel. This check doesn't suffice for a channel shared across an Enterprise Grid. The API is in beta, for Claude Enterprise organizations only.